An open-source maintainer, Farida, publishes her Claude Code footer script, and users report that it breaks in brand-new sessions and outside git repositories. She had tested it only mid-conversation in her own repository.

A status line script reads session JSON on stdin, and that JSON has two kinds of gaps. Some fields are left out entirely, such as `workspace.repo`, `vim`, `pr` and `worktree`. Others are present but can be `null`: `context_window.current_usage`, and `context_window.used_percentage` and `context_window.remaining_percentage` early in the session.

Missing fields call for conditional access, and `null` values call for fallback defaults. Farida's revision does both:

```bash
input=$(cat)
pct=$(echo "$input" | jq -r '.context_window.used_percentage // 0')
repo=$(echo "$input" | jq -r 'if .workspace.repo then .workspace.repo.name else empty end')
echo "$repo ${pct}%"
```